The manager of a small gym knows roughly what he wants to ask new members, but every time he sits down to word the questions he stalls. He can explain the idea in a sentence or two and would like something to turn that explanation into usable questions.

The Tally plugin in the Claude marketplace is described as working this way. According to its listing, the user describes the form they need in plain English, and the app generates clear, well-structured questions that can be used right away. The listing says this takes a person from idea to ready-to-build form in seconds.

For the gym manager, the step is to write out his need in ordinary words, such as a sign-up form asking about fitness goals and preferred class times. By the listing's account, Tally generates the questions from that description.